**Four kinds of traffic that never return a token**

An insurance firm summarizes claims with Claude, live by day and in batches overnight. Its refusal log shows `stop_details.fallback_credit_token` and `fallback_has_prefill_claim` both `null` on many rows, even though the beta header was sent.

Fallback credit (beta) supplies that token so a refused request can be retried on another model, but it withholds the token in these cases:

- The request is part of a batch, which explains the overnight rows.
- The model doesn't support fallback credit. Supported models include claude-opus-5-5 and claude-sonnet-5-5.
- The refusal came after a tool call that didn't match the firm's schema.
- The request turned on `resumption`. In that case the path forward is to resume on another model.

The handler should check for `null` before building a retry. Other conditions, such as cache reads or continuable output, apply as well.